The `required` array in a Claude Agent SDK structured output schema lists the fields that must be present, so a field left out of it is optional. The agent fills in the optional fields it can find data for and omits the rest. In the TODO tracking example, where an agent reports TODO comments and who added them, `author` and `date` are optional because git blame information might not be available for all files. The TypeScript schema for one TODO item:

```typescript
{
  type: "object",
  properties: {
    text: { type: "string" },
    file: { type: "string" },
    line: { type: "number" },
    author: { type: "string" },
    date: { type: "string" }
  },
  required: ["text", "file", "line"]
}
```